Users of the official C# SDK for the Claude API should get identical behaviour whether they consume the modern .NET build or the netstandard2.0 build. Removing a feature from one target with a compile-time guard breaks that rule. If netstandard2.0 lacks an API, the contributor guide of anthropics/anthropic-sdk-csharp offers two routes: pick an equivalent available on all targets, or write an internal shim. Existing shim files are `src/Anthropic.Bedrock/LocalShims.cs`, `src/Anthropic/Core/HttpContentExtensions.cs` and `src/Anthropic/Shims.cs`.